**Minimum prompt length for dispatching a Claude Code background session**

Four characters is the shortest prompt that starts a session from the input at the bottom of agent view, the research-preview screen opened with `claude agents` in Claude Code. A task description like `investigate the flaky checkout test` is what belongs there, and a conversational opener doesn't. So that an accidental keypress can't launch a session, anything under four characters is refused with the hint `Too short`.